**Q: What formats can I pull a Google Doc out as through the Drive API? I'm hoping for Markdown.**

Markdown is available. The Google Drive API v3 reference in the google-drive-api skill, part of the google-drive plugin in Anthropic's claude-tag-plugins repository, lists nine targets for Google Docs on `files.export` (`GET /files/{fileId}/export`, where the `mimeType` param is required):

- `text/plain`
- `text/markdown`
- `text/html`
- `application/zip` (HTML)
- `application/rtf`
- `application/pdf`
- `application/epub+zip`
- `application/vnd.oasis.opendocument.text`
- `application/vnd.openxmlformats-officedocument.wordprocessingml.document` (.docx)

Pass `mimeType=text/markdown` to get Markdown, or the last value to get a Word file. HTML appears twice, once as `text/html` and once as `application/zip`. The same reference gives the export endpoint a maximum of 10 MB.

```
GET https://www.googleapis.com/drive/v3/files/{fileId}/export?mimeType=text/markdown
```